The free version of Claude is open to anyone in a supported location. To get it, go to claude.ai and sign up using an email address. It is the no-cost alternative to the paid individual plans (Pro, Max and Ultra), for which Anthropic does not offer standard discounted pricing.